Tomás estimates runtime charges for a research agent by timing every thread in its session and adding the durations together. When three threads work side by side for a minute, his script records three minutes.

That sum overcounts. In the beta Claude Managed Agents API, the figure he needs is `active_seconds`, inside the `usage` object of a `session.usage` event. It is the cumulative time in seconds during which the session had at least one thread in running status. Overlapping activity from concurrent threads is counted once, so his three parallel threads contribute 60 seconds, not 180. The session's runtime cost is priced on this duration.

To read it, Tomás calls List Events (`GET /v1/sessions/{session_id}/events`) with `types[]=session.usage` and the header `anthropic-beta: managed-agents-2026-04-01`. The field is optional and is a number in double format.